**Q: I assume one broad scope covers all of Zoom Video Management, so I can request it once and call anything. Right?**

Don't assume that. The Video Management reference file in the Zoom plugin for Claude (Anthropic's knowledge-work-plugins repository) notes that scope names, the permissions an app holds for API calls, are defined per operation and frequently use granular names. Its endpoint tables give the method, path, summary and operation ID for each call, and they do not list scopes.

The reference's instruction is to check the Zoom API Hub operation page for the exact scopes before implementation. If your app calls both `listVideoChannels` and `createPlaylist`, look up the operation page for each one separately and note the scopes it shows.